# How to invite someone to a Console or API organization with the Claude API

The Claude API adds people to an organization through invites. An invite is created with `POST /v1/organizations/invites`, the Create Invite endpoint, which invites a user to join by email.

**1. Choose the address and the role.** The request body has two required fields. `email` is a string in email format, and `role` is the organization role that the person will hold. A third field, `rbac_group_ids`, is optional. Console and API organizations accept four roles: `user`, `developer`, `billing` and `claude_code_user`. The `admin` role cannot be assigned through the API.

**2. Send the request.** The `anthropic-version` header is optional on this endpoint, and this call includes it.

```bash
curl https://api.anthropic.com/v1/organizations/invites \
    -H 'Content-Type: application/json' \
    -H 'anthropic-version: 2026-10-21' \
    -H "Authorization: Bearer $ANTHROPIC_API_KEY" \
    -d '{
          "email": "user@example.com",
          "role": "developer"
        }'
```

**3. Read the response.** A successful call returns an `OrganizationInvite` object. Its `type` is always `"invite"`, and `id` identifies the invite. The object also holds the invited `email`, the `role`, a `status`, the sender in `created_by`, and `rbac_group_ids`, which is `[]` when no groups are recorded.

**4. Note the dates.** Three fields are RFC 3339 datetime strings. `invited_at` records when the invite was created, `expires_at` records when it expires, and `accepted_at` records when it was accepted. Code that parses `accepted_at` has to allow for null, since the field can be null.